Every Monday, Tomás, an analyst at a regional utility, is asked how the company's automated assistant handled customers the week before. He would like a script that pulls conversation transcripts and survey results, and he is unsure which permission covers them.

His assistant runs on Zoom Virtual Agent (ZVA). The classic OAuth scopes reference in the Zoom plugin, found at `partner-built/zoom-plugin` in Anthropic's knowledge-work-plugins repository, lists the matching scope, meaning the named permission an app requests:

```
zva_report:read
```

According to that reference, the scope is for viewing ZVA engagements, and five APIs are associated with it:

- Get ZVA query details
- Get ZVA transcripts
- Get ZVA variable details
- Get ZVA engagements
- Get ZVA Surveys

Get ZVA transcripts and Get ZVA Surveys cover his two immediate needs. Query details, variable details and the engagements themselves are listed under the same scope, so one classic scope covers all five calls.